A translation agency is adding a second path from Claude to its internal tools, this one for glossary servers, next to an older one for project tracking. The developer's deployment template has a single field for credentials that both paths would read.

The template needs a separate value for each path. These are two MCP tunnels in Claude Enterprise, and any connect token or setup token works for one tunnel only. The glossary tunnel requires its own connect token, which lets a tunnel client connect and receive requests. If the setup component creates its certificates, it also requires its own setup token for managing that tunnel's certificate authorities.

Creating them is an Owner's or Primary Owner's task in claude.ai. That person also selects each lifetime: 90, 180, or 365 days for a connect token, and 1 or 7 days for a setup token.